**Q: Most turns in my docs assistant are small talk, so I run Claude Fable 5.1 cheaply at `low`. A few turns really need a lookup and don't get one. Ideas?**

At the `low` effort level, Claude Fable 5.1 calls search and retrieval tools less readily than Claude Fable 5 does, and it answers from memory more often. Since only a few of your turns depend on a lookup, consider changing effort mid-conversation: raise it for those turns and leave the rest of the conversation at `low`. In some cases that is the simplest fix. In other cases, a system prompt nudge toward verification helps, telling the model that recognizing a name differs from knowing its current state and that such names should be searched as the user wrote them.